Halfway through a conversation about a webinar deck, Carlos, a marketing consultant on Claude's Max plan, decides he is done describing his client's colors by hand. He wants to save the brand properly, and he also can't remember whether he saved one before.

A design system stores a brand's colors, type and components for Claude to reuse, and there are two places to start one. In the message box of any conversation, Carlos can open the + menu, choose Design system, then New design system. The other place is Settings > Design systems, which has a New design system button. That Settings page also answers his second question, because it lists the design systems he can use. The feature is in beta on Pro, Max, Ultra, Team and Enterprise plans, and Free accounts don't have it.